The `budget` block in a Claude Managed Agents deployment file limits spending. It has `type: limit` and a `max_list_cost` object with `currency` and `amount`. The `amount` is a string counted in cents, so the Field monitor quickstart's `"500"` in `USD` sets a limit of $5.

```yaml
budget:
  type: limit
  max_list_cost:
    currency: USD
    amount: "500"
```